**Scope of manual cleanup after a failed `claude purge`**

`claude purge` clears a project's local state in Claude Code, and a failed run sometimes needs an extra manual cleanup. Two conditions set its scope. The version that matters is the one that ran the failed purge, and the step applies when that version was before v2.1.339. The paths that matter are those in the `Couldn't delete` list that sit inside `~/.claude/projects/`, `~/.claude/tasks/`, `~/.claude/debug/`, or `~/.claude/file-history/`. Listed items elsewhere aren't part of this extra step.